**What a runnable eval for a Claude app consists of**

An eval for an application built on the Claude API has three parts: input examples, a way to run the app on each input, and a way to grade each output. The piece that ties them together is the runner, a script or test file with five jobs. It loads the inputs, runs the app against each one, grades each output, writes per-case results to disk, and prints a summary line.

That summary line carries the headline score together with a confidence interval. The interval is what allows a developer to tell signal from noise when reading the score.

The runner should be simple and should look like the rest of the repository. Where a project keeps a `scripts/` directory full of Click CLIs, the eval becomes one more Click CLI. Where everything is pytest, the eval becomes a pytest.

Cases should run concurrently. In Python, something like an `asyncio.Semaphore` bounds the number of in-flight requests, and its limit is set near the account's rate limit. A full pass then finishes in minutes rather than hours, and that quick turnaround is what makes it practical to iterate on the result.

When starting fresh, output goes to `.claude/hillclimb/<flow>/baseline/`, where `<flow>` names the app flow under test. The hillclimb loop, which a developer may run later, adds `v1/`, `v2/` and further siblings under the same parent directory. A team that already likes its own results layout can keep it, provided each case carries the full transcript, `usage`, cost and grade, all from the same model call.